After arranging zero data retention (ZDR) with Anthropic, a Claude Platform user can check whether it is actually in effect on the account. ZDR means inputs and outputs are not stored, with exceptions for legal compliance and for combating misuse or harm. To verify it, open Settings, go to Privacy Controls, and look at Data retention period. Written as a full path, that is Settings > Privacy Controls > Data retention period.